**Q: I tried wiping my project's history with `claude purge` and it printed "Couldn't delete" with some items under it. What is that telling me?**

In Claude Code, `claude purge` deletes the local state kept for a project: transcripts and auto memory under `~/.claude/projects/`, per-session `tasks/`, `debug/` and `file-history/` entries, matching prompt lines in `history.jsonl`, and the project's entry in `~/.claude.json`. A `Couldn't delete` message means the purge failed on the items it lists, so the job is unfinished.

Work through that list by fixing the cause or following the instructions shown for each item, then repeat the command. Include the project's path if you originally chose the project from the interactive list. A purge that failed on a version before v2.1.339 also needs some listed paths removed by hand: those inside `~/.claude/projects/`, `~/.claude/tasks/`, `~/.claude/debug/` or `~/.claude/file-history/`.